**Q: In the playground skill's diff review layout, the commit info sits in a banner above the diff, correct?**

No, the layout places it beside the diff. The diff review template of the playground skill, from the playground plugin in anthropics/claude-plugins-official, lays out the page with a commit header on one side and the diff content on the other. The commit header shows the hash, the message and the author/date. The diff content shows files with their hunks, along with line numbers and +/- indicators. A third area, the prompt output panel, is fixed at the bottom-right. It has a "Copy All" button and shows all comments formatted for the prompt.